**Q: Who handles the regulatory paperwork after the science is done? Still Claude Science?**

Anthropic's Claude Science product guide assigns that work to neighboring products. Once results leave the lab, the surrounding Claude surfaces, Cowork and Microsoft 365, pick up the document load. The guide attaches a condition to the handoff: qualified human review takes place before anything enters a regulated record. It calls this category adjacent document and regulatory work and keeps it separate from the three research lifecycle stages that Claude Science covers, which are "Discover and plan," "Analyze" and "Polish and publish."